**Confirming that Claude Desktop on 3P is not running before copying its data**

No `claude` process should be active while an administrator copies the user data folders of Claude Desktop on third-party (3P) into a backup on Windows. An empty process list is the signal to proceed, and any listed process means the copy waits. The check is made before the copy begins, from a Windows PowerShell session that is elevated, with this command:

```powershell
Get-Process -Name claude -ErrorAction SilentlyContinue
```